Subtitles for a streaming service's back catalog need plot synopses, and the job has no fixed delivery date. An old cost note in the team's wiki gives a single bulk figure for "Sonnet," which a developer suspects is out of date.

In the Batch API, which processes requests asynchronously at a 50 percent discount, the Claude Sonnet price depends on the version. Claude Sonnet 5.6, Sonnet 5.5 and Sonnet 5 cost $1 per million input tokens and $5 per million output tokens. Claude Sonnet 4.6 costs $1.50 and $7.50.

Two retired models are listed at that same $1.50 / $7.50 rate. Claude Sonnet 4.5 is retired except on Amazon Bedrock's `bedrock-runtime`, and Claude Sonnet 4 is retired except on Claude Models on Google Cloud (Google managed). Moving the synopsis job from Sonnet 4.6 to Sonnet 5.6 cuts each per-token batch rate by a third.